**How idle MCP servers stay light on context in Claude Code**

The context window is a session's working memory, and tool schemas loaded into it take up space. Claude Code can keep unused Model Context Protocol servers from filling it by beginning a session with just the server instructions and the names of the tools. A complete schema is retrieved only at the moment Claude chooses that particular tool. This deferral of schemas is called MCP Tool Search.